A university desktop support specialist is setting up a new laptop for a physics lecturer. The lecturer's list of software includes the science app that ran on her previous machine, and the specialist has spent half an hour hunting for an installer.

He can stop searching. The Claude Science desktop app is no longer offered for download, and that includes installing it again or installing it on another computer. Access to the app ended on December 16, 2026 for Pro, Max, Ultra and Team plans, and on January 8, 2027 for Enterprise plans.

Claude Science is now in Claude, which is where the lecturer should use it. Her saved work from the desktop app won't be deleted, but it won't move automatically. She adds it to Claude at claude.ai/move-claude-science.